A CV% of 2.3%, a % recovery of 98.7%, a relative quantity of 2.5x, a 260/280 ratio of 1.89, a concentration of 125 ng/µL taken from a standard curve and a viability of 95.2% have one thing in common. The instrument-data-to-allotrope skill of the Bio-Research plugin, in its field classification guide, treats all six as calculated/derived data. When they are mapped to the Allotrope Simple Model (ASM), every one of them is written to the same field, `calculated-result`.